Consider programmatic tool calling when a Claude Platform agent shows repetitive chains of small tool calls that could run as a single batch. The feature lets Claude write one script, run in Anthropic's code execution sandbox, that makes those calls together. Its fit depends on the shape of the work: the chain of tool calls has to be one that can run as a single script.